**The `name` field for Cowork and Claude Code connector calls**

The `name` of a `tool_use` block identifies the connector directly in Cowork and Claude Code local session transcripts from the Claude Enterprise Compliance API. Each connector (MCP server) tool is called under its own name, following this pattern:

```text
mcp__<server>__<tool>
```

Claude Science sessions do not work this way. Their connector calls are embedded in code passed to the `repl` tool, so the block name reveals nothing about which connector ran.